The `X-Amzn-Bedrock-Service-Tier` header that Claude Desktop on 3P sends gets its value from a single managed-configuration setting, supported from version 1.5186.0. Administrators who want on-demand service leave that setting empty, and those who want a specific tier pick either `priority` or `flex`, the only two allowed choices. The app names the setting "Bedrock service tier", and the key is `inferenceBedrockServiceTier`.